**Q: What data does the Claude Cookbook Text to SQL tutorial query? Do I have to bring my own database?**

You don't. The Claude Cookbook guide "Text to SQL with Claude" (published September 23, 2024) uses a test SQLite database at `data/data.db` throughout. It has two tables, `departments` and `employees`:

```sql
CREATE TABLE IF NOT EXISTS departments (
    id INTEGER PRIMARY KEY,
    name TEXT NOT NULL,
    location TEXT
);
CREATE TABLE IF NOT EXISTS employees (
    id INTEGER PRIMARY KEY,
    name TEXT NOT NULL,
    age INTEGER,
    department_id INTEGER,
    salary REAL,
    hire_date DATE,
    FOREIGN KEY (department_id) REFERENCES departments (id)
);
```

The tables are linked by a foreign key: `department_id` in `employees` references `id` in `departments`, which ties an employee to a department's name and location. The Python notebook keeps the file path in `DATABASE_PATH = "data/data.db"`.